**Our agent drives a browser, edits files, and talks to an MCP server. Does our own key reach what those tools store, or just the chat messages?**

It reaches tool data as well. Customer-managed encryption keys (CMEK) on Claude Platform encrypt your MCP and tool configuration, along with data stored at rest by browser use, text editor, and the MCP connector (beta).

Coverage extends to at-rest data from bash, code execution, computer use, web search, web fetch, structured outputs, the advisor tool (beta), and context management (beta). Two caveats apply. Structured outputs are turned off for Claude Fable and Claude Mythos models in CMEK organizations. Data that isn't at rest, or has a TTL under 24 hours, uses Anthropic's key.